Priya, a backend engineer at a logistics startup, has been asked to write a client wrapper for a Claude feature that her team has only heard described in a meeting. Before she sketches any classes, she wants to know where the endpoints are documented and how many kinds of object she has to model.

The feature is the Memory Stores API, documented in the beta section of the Claude API reference on platform.claude.com. All of its endpoints share the base path `/v1/memory_stores`, and they cover three resources: memory stores, memories and memory versions. Priya therefore needs three groups of calls, one for each of these path prefixes:

```
/v1/memory_stores
/v1/memory_stores/{memory_store_id}/memories
/v1/memory_stores/{memory_store_id}/memory_versions
```

The first prefix handles the stores themselves. The second and third, for memories and memory versions, both begin with a `memory_store_id`.